**A deployment that spans Amazon Bedrock and other platforms**

One model string isn't enough for a service that calls Claude Fable 5.2 both through Amazon Bedrock and through another platform such as the Claude API. Bedrock requests must go to `bedrock-runtime`, because no other Bedrock endpoint serves the model, and they carry an inference profile ID. Every other platform uses the plain model ID, the successor to `claude-fable-5-1`:

```text
Amazon Bedrock (bedrock-runtime):  global.anthropic.claude-fable-5-2
All other platforms:               claude-fable-5-2
```

The Bedrock value shown is one example of an inference profile ID.